**Q: I remember wiping old Code sessions, conversations and all, from the Storage window. Now it only offers worktrees. Am I misremembering?**

Your memory is right, and it describes older versions. Before Claude Desktop 6.28899.2, users of Claude Desktop on third-party (3P) could also use the **Storage** window to delete inactive Code sessions and their conversations.

In 6.28899.2 or later, you select Code sessions in a list and the window removes their Git worktrees, including files that Git ignores, while the sessions and their conversations stay. If a selected worktree has uncommitted changes, the app asks you to confirm, and then those changes are lost. You can still delete your own sessions elsewhere in the app, for example from the sidebar.